**Can I use the sign-out call as a temporary suspension?**

*An employee is going on leave and shouldn't use Claude until he's back. Killing his sessions in our Claude Enterprise org seems tidier than removing him.*

It won't hold. Signing a member out everywhere through the Admin API (`POST /v1/organizations/users/{user_id}/sign_out`, in beta) ends his sign-in sessions, trusted devices and OAuth tokens for your organization, but nothing stops him from signing in again right away.

Two measures keep a person out. One is removing him from the organization. The other, available if your organization requires single sign-on, is disabling his account in your identity provider. Disabling alone might leave open sessions running, so first sign him out of the identity provider, then out of Claude.